System prompt blocks have no dedicated class in C# code for the Claude API. A developer who expects one named `SystemTextBlockParam` will not find it and should write ordinary `TextBlockParam` objects in a `List<TextBlockParam>`. A plain `string` is the other accepted form. Both fit the `System` property because it is declared with a nullable union type, `MessageCreateParamsSystem?`.

```csharp
System = new List<TextBlockParam> {
    new() { Text = "Answer in short paragraphs." },
},
```